**A colleague claims asking Claude the question last gives "30% better answers, guaranteed." True?**

The number is real, but the guarantee isn't. In long-context prompts for Claude (large documents or data-rich inputs of 20k+ tokens), putting the query at the end, after the documents, can improve response quality by up to 30 percent in tests. "Up to" makes 30 percent the upper figure from those tests, not a fixed gain on every request. The benefit shows especially with complex, multidocument inputs, such as an annual report analyzed alongside a competitor analysis. The layout itself is sound advice: placing long-form data at the top, above the query, improves performance across all Claude models.